# Decision guide: choosing an effort level for Claude Fable 5.2

The effort level on the Claude API sets how much thinking, tool use, time, and tokens Claude Fable 5.2 spends on a turn. Begin at `high`, which is the model's default on the Claude API, and let your own evals justify any move up or down. The questions below point to a candidate level.

**Is the work quick back-and-forth, well specified, or high in volume?** Try `low`. Fast, intelligent subagents are one example of a high-volume workload that fits. On coding evaluations, Claude Fable 5.2 at `low` does better than past models did at `low`, and in Anthropic's testing it came close to the scores Claude Fable 5.1 reached at higher effort.

**Is it interactive coding, chat, or everyday knowledge work?** Try `medium`.

**Is it hard coding, research, agentic work, or a long unattended run?** Stay at `high`, and expect Claude Fable 5.2's turns to take noticeably longer to finish than they do at `medium`.

**Is it your hardest long-running coding or agentic work, and have you measured a gain?** Only then choose `xhigh`. On Anthropic's internal coding evaluations, this level lifted Claude Fable 5.2's scores slightly while consuming many more tokens.

**Are you measuring the model's ceiling, or running a rare task where time and tokens don't matter?** That is the purpose of `max`. It is most reasonable for open-ended problems, scientific discovery and mathematics among them. Turns at `max` on Claude Fable 5.2 are slow and use many more tokens than turns at `xhigh`.